**Q: List of Zoom API hosts by region?**

The Zoom Plugin's API Architecture reference gives these API URLs for the Zoom REST API. Each one becomes a base URL once `/v2` is added, so the Canadian base URL is `https://api-ca.zoom.us/v2`.

| Region | API URL |
|---|---|
| Global (default) | `https://api.zoom.us` |
| Australia | `https://api-au.zoom.us` |
| Canada | `https://api-ca.zoom.us` |
| European Union | `https://api-eu.zoom.us` |
| India | `https://api-in.zoom.us` |
| Saudi Arabia | `https://api-sa.zoom.us` |
| Singapore | `https://api-sg.zoom.us` |
| United Kingdom | `https://api-uk.zoom.us` |
| United States | `https://api-us.zoom.us` |
| Vanity account | `https://{vanity}.zoom.us` |

Regional URLs are for compliance and are not required, since the global URL always works regardless of user region.